`MessageCreateParams` and `Message` form the input and output of one call in the Anthropic Java SDK. The first, in the package `com.anthropic.models.messages`, is passed to `client.messages().create(...)`, and the second is what that method returns. The pair follows the SDK's general pattern for the Claude API: build an instance of a `Params` class, pass it to the corresponding client method, and receive the response deserialized into an instance of a Java class.

```java
MessageCreateParams params = MessageCreateParams.builder()
    .maxTokens(1024L)
    .addUserMessage("Hello, Claude")
    .model(Model.CLAUDE_OPUS_5_6)
    .build();

Message message = client.messages().create(params);
```